Meetings and bots each have their own tools in one QA integration for Claude. On the meeting side are `get-meeting-transcript` and `get-meeting-set`, and on the bot side are `get-bot-profile`, `get-bot-credentials`, `get-bot-compat` and `ack-bot-events`. Alongside them sit `get-last-run-workflow-detail`, `get-batch-view-url`, `get-manual-session-details` and `approve-agentwatch-pairing`. These ten tools belong to TestChimp MCP, listed in the Claude marketplace as a QA platform for coding agents.